Lucas, a hobbyist building a mod as a Claude Code plugin, wrote a TypeScript declaration file for it. He pointed to the file using its full location in his home folder, which exists only on his laptop.

In the manifest, `.claude-plugin/plugin.json`, a path is a string relative to the plugin root, such as `"./custom/commands"`. The plugin root is the directory that contains `.claude-plugin/`, not that folder itself. The `types` field takes such a path to a `.d.ts` file that declares the mod's `$.state` values and `$` nouns.

```json
{
  "name": "my-mod",
  "types": "./types/mod.d.ts"
}
```

He keeps `types/` at the plugin root and runs `claude plugin validate ./my-mod`, which reports `Validation failed` for a path that is missing or escapes the plugin root.